Invoices at a construction firm are reconciled by an agent that starts long matching jobs and lets them finish in the background. Its developer swaps in a different Claude model, and the Messages API now rejects requests with a 400 `invalid_request_error` containing `does not support async tools`.

A request uses async tools if it has the wait tool, a running result (`status: "running"`), or a late result that follows an earlier result of the same call. The new model doesn't support them.

The simplest fix is a model that supports async tools. To keep the new model, the developer ends each running call, replaces each async call's first result with one final result, removes the late results and any emptied `user` message, and removes the wait tool from `tools`. Removing the wait tool invalidates the prompt cache from the start, and the edits can fail the prefix check if responses have thinking blocks.